**Is there a set list of reasons for leaving a lever untested in a Claude API latency search? I keep inventing my own wording.**

There are eight. In the options table of a measured latency search (many changes weighed on an eval), a lever with the status "not tried" carries one of these reasons:

- doesn't apply here
- not available
- already in the baseline
- not asked for
- small expected gain
- above your cost limit
- out of budget
- needs an eval

"Above your cost limit" comes with the lever's price, and if the limit was the default rather than one the user named, the entry says that no extra cost was agreed. Confirm "not available" on the lever's freshly fetched page, never on a cached availability list alone, because the eval never gets to correct a skip.